**The `Bash` tool in the Claude Agent SDK**

`Bash` is the Claude Agent SDK tool for running commands in the terminal. Include it in the allowed tools to pre-approve it for your agent. In Python, that means adding it to `allowed_tools`:

```python
options = ClaudeAgentOptions(
    allowed_tools=["Read", "Glob", "Bash"], permission_mode="acceptEdits"
)
```

This configuration also pre-approves `Read` and `Glob`, and the `"acceptEdits"` permission mode auto-approves file edits. Because `allowed_tools` pre-approves rather than restricts, the agent can still call tools outside the list, subject to the permission mode. TypeScript spells the option `allowedTools`.